**`export ANTHROPIC_API_KEY` and its scope**

This `export` command makes a Claude API key available as an environment variable. Create the key first, then substitute it for the placeholder:

```bash
export ANTHROPIC_API_KEY="sk-ant-..."
```

The Claude SDK and the `ant` CLI both read `ANTHROPIC_API_KEY` automatically. The setting applies only to the current shell session. Setting the key for every new shell, or on Windows, is covered separately under the CLI's authentication options.